To get several tool calls from one Claude API response, a developer can pick from five model families. The Haiku choices are `claude-haiku-4-5-20251001` and `claude-haiku-5-5`. Sonnet offers `claude-sonnet-4-6`, `claude-sonnet-5`, `claude-sonnet-5-5` and `claude-sonnet-5-6`. For Opus, the IDs are `claude-opus-4-5-20251101`, `claude-opus-4-6`, `claude-opus-4-7`, `claude-opus-4-8`, `claude-opus-5`, `claude-opus-5-5` and `claude-opus-5-6`. Fable has `claude-fable-5`, `claude-fable-5-1` and `claude-fable-5-2`, while Mythos has `claude-mythos-preview`, `claude-mythos-5`, `claude-mythos-5-1` and `claude-mythos-5-2`. All of these are supported models for parallel tool use.